**What's `enforcement_action` for?**

*New to these files. Every Safety Case we've had so far shows `"enforcement_action": null`. Is that something we fill in after reviewing?*

No, that field comes from Anthropic, and you shouldn't edit the Safety Case file. In Enterprise Frontier Safeguards (beta on Claude Platform), `enforcement_action` is either `null` or an object whose `type` names an action that Anthropic took before it sent you the Safety Case. So a non-null value reports something that has already happened by the time the file reaches `review-cases/` in your Case bucket. Set up an alert on any value other than `null`, whatever the `type` turns out to be.